# Decision Guide: Putting Checks on Teammates in Claude Code

Agent teams (experimental, off by default, enabled with `CLAUDE_CODE_EXPERIMENTAL_AGENT_TEAMS=1`) let a lead session coordinate separate Claude Code instances called teammates. Three mechanisms add a check to a teammate's work, and they differ in who or what does the checking.

**You want the teammate to plan first on a complex or risky task.** Launch the lead with `--permission-mode plan`, then request the teammate, for example "Spawn an architect teammate to refactor the authentication module." The teammate works in plan mode until its plan is ready. This route gives you planning without review: if you leave the teammate's permission mode unchanged, Claude Code approves the plan on arrival.

**You want the lead to judge the plan.** This option is for a running in-process teammate, meaning one that lives inside your main terminal. View its session and press `Shift+Tab` to switch it into plan mode. For that run, the lead reviews the plan in place of Claude Code's automatic approval, then either approves it or sends it back for revision. The decision stays with the lead, because by default you aren't asked.

**You want a rule enforced at a fixed point.** Use hooks, and exit with code 2 to intervene:

| Hook | Runs when | Exit code 2 |
| :- | :- | :- |
| `TaskCreated` | a task is being created | prevents creation, sends feedback |
| `TaskCompleted` | a task is being marked complete | prevents completion, sends feedback |
| `TeammateIdle` | a teammate is about to go idle | keeps it working, sends feedback |

For example, a rule about what counts as finished belongs in `TaskCompleted`, and a rule about which tasks may enter the list belongs in `TaskCreated`.